**Q: I figured each item in a Claude message batch either succeeds or errors, so my Java code handles those two. A few IDs never show up in my output. What am I missing?**

There are four outcomes in the Message Batches API, not two. In the Java SDK, `result()` on a `MessageBatchIndividualResponse` (the result for one request) has `succeeded()`, `errored()`, `canceled()` and `expired()`, each handled with `ifPresent`. Code covering only the first two skips canceled and expired requests.

```java
String id = response.customId();
response.result().succeeded().ifPresent(ok -> System.out.println(id + ": ok"));
response.result().errored().ifPresent(failed ->
    System.out.println(id + ": " + failed.error().error()));
response.result().canceled().ifPresent(canceled -> System.out.println(id + ": canceled"));
response.result().expired().ifPresent(expired -> System.out.println(id + ": expired - resubmit"));
```

An expired request needs to be resubmitted, so collect those IDs for another submission.